`output_config` on a system message is where per-message `effort` is set. Claude Models on Google Cloud (Anthropic managed) offers this in beta for ten models:

- Claude Fable 5.2 and Claude Fable 5.1
- Claude Mythos 5.2 and Claude Mythos 5.1
- Claude Opus 5.6, Claude Opus 5.5 and Claude Opus 5
- Claude Sonnet 5.6 and Claude Sonnet 5.5
- Claude Haiku 5.5

The feature's beta name is `mid-conversation-output-config-2026-07-01`.